**`/batch <instruction>` in Claude Code**

`/batch` is a bundled Claude Code skill that orchestrates large-scale changes across a codebase in parallel. It researches the codebase, decomposes the work into 5 to 30 independent units, and presents a plan. After you approve, it spawns one background subagent per unit in an isolated worktree. Each subagent implements its unit, runs tests, and opens a PR or reports what happened. It needs a git repository, or a `WorktreeCreate` hook that creates the worktrees, and outside git it needs v2.1.281 or later.

```
/batch migrate src/ from JavaScript to TypeScript
```